"We talk in Microsoft Teams all day. Does that rule us out?" asked a UX writer at an insurance company, looking at the design plugin in Anthropic's knowledge-work-plugins repository. She had seen Slack mentioned and assumed it was required.

Messaging falls under the plugin's chat connector category, which plugin files refer to with the placeholder `~~chat`. The included MCP server for that category is Slack, and Microsoft Teams is listed as another option. An MCP server is the connector that links the plugin to an outside tool. The plugin describes its workflows by category, so `~~chat` stands for whichever chat tool the user connects. A Slack team uses the included server. The writer's team would instead connect an MCP server for Microsoft Teams, since any MCP server in the category works.